**Tracing a Message Batches API call**

A call to the Message Batches API can be traced from both sides in OpenTelemetry. The Anthropic SDK records its span, and the Claude API's span for the same request is nested under it, with nothing further below. Kind and parent are determined just as they are for `anthropic.messages.create`. Both spans use the name `anthropic.messages.batches.<method>`, where `<method>` is the method called, such as `create` or `list`.